**Memo: evidence for extending Claude Code to the mobile group**

*To:* Engineering leadership
*From:* Developer tooling

We propose giving the mobile group access to Claude Code, and we will support the proposal with numbers from the Claude Code Analytics API. This Admin API endpoint supplies daily aggregated metrics for Claude Code usage on the Claude API, which is how our current developers use it. Adoption monitoring and ROI justification are among its common uses: it helps identify the teams and users getting the most value, and it gives concrete metrics for arguing that internal use should continue and grow.

**What we will show.** For each existing team we will report sessions, lines of code added and removed, commits and pull requests created through Claude Code. We will add an acceptance rate for each tool type (Edit, MultiEdit, Write and NotebookEdit), calculated as `accepted / (accepted + rejected)`. As an illustration, 45 accepted Edit proposals against 5 rejected ones is 45 out of 50, or 90 percent.

**How far back we will look.** We never exported these metrics while the rollout was under way, and that does not block us. The API retains historical data and keeps it accessible, and no deletion period is specified, so the earlier months can be requested now. Each request returns a single day, so a six-month view takes at least one call per day.

**What the analysis costs.** The API calls themselves are free, however many days we retrieve. We need an Admin API credential, such as a Console Admin API key; a key scoped to a single workspace will not work.